Chain 5 of Anthropic's claude-for-manufacturing plugin, which runs from a supplier-caused escape to an alternate source, is instrumented with three timestamps, not two. `escape_detected_at` opens the window: `ncr-writeup` stamps it, it is carried forward from the `ncr.md` contract, and it is required when `escape_occurred` (nonconforming parts reached a customer). `determination_made_at` is the required middle stamp, set by `root-cause-capa` when the supplier-caused flag is raised. `rfq_issued_at` is recorded by `supplier-quote-request` and closes the window.